A wedding-planning site sends vendor brochures to Claude from Ruby. An oversized request and an expired API key currently show couples the same apology, and the developer wants distinct handling.

The Claude API Ruby SDK maps HTTP statuses to classes in the `Anthropic::Errors` module:

| Status | Class |
| --- | --- |
| 400 | `BadRequestError` |
| 401 | `AuthenticationError` |
| 403 | `PermissionDeniedError` |
| 404 | `NotFoundError` |
| 409 | `ConflictError` |
| 413 | `ContentTooLargeError` |
| 422 | `UnprocessableEntityError` |
| 429 | `RateLimitError` |
| 504 | `GatewayTimeoutError` |
| 529 | `OverloadedError` |
| Every 5xx | `InternalServerError` |

The oversized request is a 413 and the expired key is a 401. Each error code, a value naming one specific cause, also has its own class. `Anthropic::EnforcedSpendLimitReachedError` is an example, and it sits outside that module. Rescue narrower classes first, because a class also catches its subclasses.